A freelance technology writer is preparing a short recap of a conference panel on regional AI building scenes and needs each speaker's name matched to the right organization before filing.

For the Code with Claude session "Same model, three different worlds: Japan, India, Australia", the listing gave four participants. Jason Bigman was listed with Anthropic, Rye Smith with Spruik Co., Sumeet Doshi with HaemoLink, and Yuta Hayashi with Determinant, Inc. The session was described as a conversation among three builders who anchor their local Claude communities, moderated by Anthropic's Head of Community. One of the four names turned up twice on the day's schedule: Yuta Hayashi was also listed for "How to integrate Claude into your daily life", a Builder stage talk from 11:30 to 12:00 presented in Japanese.